# Troubleshooting a Python Tool-Use Loop on the Claude API

In Claude API tool use, Claude asks for a tool with a tool use block, and your code answers with a tool result block. These entries cover mistakes in the loop that manages this exchange.

**The loop ends too early, or never ends.** Check the exit condition. The response's `stop_reason` equals `"tool_use"` when Claude needs a tool, so the loop should exit only when it holds something else:

```python
if response.stop_reason != "tool_use":
    break  # Claude is done, no more tools needed
```

**Only the first requested tool runs.** A single response can ask for several tools. Its `content` is a list of blocks, such as one text block followed by several tool use blocks. Process each tool use block on its own and return a separate result block for each.

**Results don't line up with requests.** Every tool use block must be answered by a corresponding result, and the pairing depends on IDs. Set the result's `tool_use_id` to the `id` of the block it answers.

**An exception in a tool stops the conversation.** A failed tool still needs a result block for Claude. Put the tool call inside `try`, then report the failure in the `except` branch, where `tool_request` is the tool use block being handled:

```python
except Exception as e:
    tool_result_block = {
        "type": "tool_result",
        "tool_use_id": tool_request.id,
        "content": f"Error: {e}",
        "is_error": True
    }
```

**Messages are stored under the wrong role.** Claude's response belongs in the conversation history as an assistant message. Tool results travel back to Claude as a user message, even though your code produced them.